`PermissionRequest` hooks in Cowork cloud sessions lost some authority in Claude Code 2.1.299 (October 14, 2026): in auto mode, such a hook could no longer approve shell commands or subagents, and those prompts wait or are denied. The release also changed Claude in Chrome in Cowork cloud sessions outside auto mode. An action on an approved site that the safety classifier flags began asking the user instead of being refused, unless managed settings apply.